**How do I force a tool call on Claude Opus 5.6?**

You can't force one through `tool_choice`, the Messages API parameter that governs tool selection. For Claude Opus 5.6, use the type `auto`, which is the default, or `none`. Any other type can produce a 400 error. When you need Claude Opus 5.6 to call a tool, request the call in your prompt, for example by telling it in the user message which tool to use.

Search for the spelling your SDK uses when you audit existing code. Java and PHP call the field `toolChoice`, while C# and Go call it `ToolChoice`. Code written for Claude Opus 5, Claude Opus 4.8, or Claude Sonnet 5 that forced a tool call needs this change.